**Decide on collaboration and data rules first**

Two decisions come before handing any research to an AI: the way you intend to work with it, and which data you are comfortable letting it see. Settling the second question means setting rules for yourself about what gets shared. This advice comes from Claude Academy's AI Fluency for Scientists course (beta), where it appears under the heading "Lay the groundwork."